Prompt caching on the Claude API lowers what a project pays and does not lower output quality, which makes it a free win, the class of cost lever that is applied first. It also carries a specific instruction about duration: caching stays on permanently. A team does not enable it for one round of cost cutting and then remove it. It remains active while the tradeoff levers (budgets, effort, model choice and multi-model architectures) are considered afterward.